**How Claude turns an inbox into structured data**

Event logistics often end up scattered across dozens of emails, each written differently. One speaker lists their equipment needs in a paragraph, another mentions a preferred time in passing, and a third writes only "sounds great." Claude is suited to this kind of material because it can connect to external tools, including a person's email, and read information where it lives. It processes many unstructured documents simultaneously, extracts specific data even when the data appears in varied formats, and turns the result into an output that can be used right away, such as a spreadsheet.

An event tracker is one application. Claude first searches the inbox for the confirmation emails. It then reads each response to find the details that were requested, such as dates, locations and logistics, and finally arranges all of the answers into a spreadsheet. Claude Academy estimates about 15 minutes for this use case.

The workflow depends on access. For Gmail, the user enables the Gmail integration in the connectors directory and checks that it is toggled on in the chat bar. Once both are done, Claude can search recent emails, pull out details related to the upcoming event and organize the logistics being tracked.

Finding the right messages does not require an exact keyword match. An organizer might send invitations with the subject "Speaker Invitation: Summit 2025" and receive replies under other subject lines, or inside older threads. Claude understands context and can locate these related emails anyway. The condition is that it needs clear direction about what it is looking for, so the request should describe the messages that matter.